**Server-side fallback: beta status and required header**

Server-side fallback in the Claude API, in which the API retries a declined request on a fallback model, was in beta as of July 24, 2026. Its `"default"` mode, turned on by setting the `fallbacks` parameter to `"default"`, has a header requirement. Requests that use the mode need this header:

```
server-side-fallback-2026-07-01
```

With the mode on, the API chooses the fallback model that Anthropic recommends for the refusal category.